**Q: Zoom Events hubs: which scopes?**

Five endpoints make up the Hubs group, and each has its own granular OAuth scope in the reference shipped with the partner-built Zoom plugin in Anthropic's knowledge-work-plugins repository:

| Endpoint | Scope |
|---|---|
| List hubs | `zoom_events:read:list_hubs` |
| List hub hosts | `zoom_events:read:list_hub_hosts` |
| List hub videos | `zoom_events:read:list_hub_videos` |
| Create a new hub host | `zoom_events:write:hub_host` |
| Remove hub host | `zoom_events:delete:hub_host` |

Each of these scopes is also available with an `:admin` suffix, such as `zoom_events:write:hub_host:admin`. Three of the endpoints are listings that use `read` scopes, while adding a host uses `write` and removing one uses `delete`.